**How big was the dataset behind Anthropic's Claude Cowork usage study, and how was it sorted?**

Anthropic sampled 1.2 million anonymized and aggregated Claude Cowork sessions, gathered between May 11 and 31, 2026, from more than 600,000 organizations. An automated system then classified each session into a taxonomy of 20 categories of work, among them business process and operations, content creation and copywriting, and software development. The labels describe the work being done in a session, not the job title of the person doing it. Anthropic published the results in "How people are using Claude Cowork" and cautioned that labels came from a classifier, not a human reviewer, so some errors are possible.